**Q: My team is split across clouds. Can I only rename a Claude Managed Agents session through api.anthropic.com, or can I do it from AWS and Google Cloud too?**

You can do it from all three. The Managed Agents Update Session operation, `POST /v1/sessions/{session_id}`, is a beta API that uses the header `anthropic-beta: managed-agents-2026-04-01`. It can be called at `api.anthropic.com`, on Claude Platform on AWS, and on Google Cloud (Anthropic managed). Anthropic's example calls differ in three ways:

- **Base URL:** `api.anthropic.com`, `aws-external-anthropic.$AWS_REGION.api.aws`, or `claude.googleapis.com` with a longer path.
- **Authentication:** an Anthropic API key as a Bearer token, AWS SigV4 signing, or a Google access token from `gcloud`.
- **Workspace:** the AWS call sends an `anthropic-workspace-id` header, the Google Cloud call puts the workspace ID in the URL path, and the direct call specifies none.